**Q: New to the Python Claude Agent SDK here. What do I use when I want to send Claude a question, then another one later, maybe with a picture, all in the same session?**

Open a `ClaudeSDKClient` and pass each message to `client.query()`. This is the Python form of streaming input, which keeps one session open for multiple messages.

What you pass depends on the message. Plain text goes in as a string. For a message with an image, pass an async generator that yields user message dicts:

```python
import base64
from pathlib import Path

async def image_message():
    image_data = base64.b64encode(Path("diagram.png").read_bytes()).decode()
    yield {
        "type": "user",
        "message": {
            "role": "user",
            "content": [
                {"type": "text", "text": "Describe this image in one sentence."},
                {
                    "type": "image",
                    "source": {
                        "type": "base64",
                        "media_type": "image/png",
                        "data": image_data,
                    },
                },
            ],
        },
    }
```

With the client open, `await client.query("your question")` sends text and `await client.query(image_message())` sends the picture.